The TTL (time to live) of a webhook subscription in the Model Context Protocol (MCP) Events extension is agreed when the client calls `events/subscribe`. Per SEP-3415 (created 2026-10-05, for protocol revision `2026-07-28` and later), the client proposes a lifetime and the server decides what to grant, which may be no expiry at all. With a finite grant, the client calls `events/subscribe` again before time runs out. Otherwise the subscription expires and the server reclaims its resources.